No **Connect tokens** section on an MCP tunnel's page in claude.ai is one of three signs to look for before correcting a wrong domain or ID in Claude Enterprise; the other two are a **Beta** badge and a **Beta token**. Any one of them identifies a research preview tunnel. Check the release next: 3.0.0 or later allows the correction steps, while an older one calls for the research preview upgrade or the Anthropic account team.